**Empty AWS account, nothing configured. Where should I start before writing any code for Claude Managed Agents on Amazon Bedrock?**

Begin with [AWS's guide to Claude Managed Agents](https://docs.aws.amazon.com/bedrock/latest/userguide/claude-managed-agents-bedrock.html), which holds the integration details for this beta on Amazon Bedrock. Follow it to set up your AWS account, your IAM roles and the sandbox where the agent's built-in tools run.

You will come back to it for two more things. It lists the permissions for both roles involved: the role that signs your requests and the role that a session runs as. It also links to the REST API reference, which is what you use to call Claude Managed Agents without an SDK.